**The PATH filter command for Claude Code on macOS and Linux**

```bash
echo $PATH | tr ':' '\n' | grep -Fx "$HOME/.local/bin"
```

This pipeline lists your PATH entries and filters them for the Claude Code install folder, `~/.local/bin`. PATH is the list of directories your shell searches for programs. Output of `/Users/you/.local/bin` or `/home/you/.local/bin` means the folder is already in PATH, so go on to check for conflicting installations. No output means you need to add `~/.local/bin` to your PATH.